**Choosing the right skill folder name for a Zoom plugin contribution**

Eighteen folder names are listed as canonical for the Zoom Developer Platform Agent Skills. Six end in `-sdk`: `meeting-sdk`, `video-sdk`, `zoom-apps-sdk`, `cobrowse-sdk`, `rivet-sdk` and `probe-sdk`. The other twelve are `general`, `rest-api`, `webhooks`, `websockets`, `rtms`, `team-chat`, `ui-toolkit`, `oauth`, `zoom-mcp`, `contact-center`, `virtual-agent` and `phone`. The file these names must stay aligned with is `skills/start/SKILL.md`, according to the repository naming conventions of the partner-built Zoom plugin in anthropics/knowledge-work-plugins.